To give a Claude API telemetry destination (an OTLP/HTTP endpoint that receives OpenTelemetry spans) a new label that people can read, send a name between 1 and 255 characters long. To remove the existing name, send `null` instead of a string. Both go in the `display_name` field of the beta request `POST /v1/organizations/telemetry_destinations/{destination_id}`:

```json
{"display_name": "Staging collector"}
```